**Q: Example of a step-by-step process overview for a SKILL.md?**

The skill-creator skill in Anthropic's anthropics/financial-services repository gives one in its workflow patterns reference, `workflows.md`. It illustrates a sequential workflow, meaning a complex task broken into ordered steps, with the job of filling a PDF form:

```markdown
Filling a PDF form involves these steps:

1. Analyze the form (run analyze_form.py)
2. Create field mapping (edit fields.json)
3. Validate mapping (run validate_fields.py)
4. Fill the form (run fill_form.py)
5. Verify output (run verify_output.py)
```

The overview is a numbered list of five steps: analyze, map, validate, fill and verify. Every step names its script or file in parentheses. Four steps run a Python script, and step 2 edits `fields.json` instead. The reference says an overview like this is often helpful towards the beginning of SKILL.md.